`apiKeyHelper`, `ANTHROPIC_AUTH_TOKEN` and `ANTHROPIC_API_KEY` are the three ways to supply the key with which Claude Code authenticates each request to an LLM gateway.

| Option | How it supplies the key |
| :- | :- |
| `apiKeyHelper` | Runs a command to fetch it |
| `ANTHROPIC_AUTH_TOKEN` | Holds a static key, sent as `Authorization: Bearer` |
| `ANTHROPIC_API_KEY` | Holds a static key, sent as `x-api-key` |

A rollout includes one of the three, unless developers sign in with their company accounts.